**Q: What would an LLM-evaluated hook for vetting Bash commands in a Claude Code plugin actually look like? I'd like a concrete config.**

The plugin-dev hook migration guide replaces its Bash validation script with this prompt hook:

```json
{
  "PreToolUse": [
    {
      "matcher": "Bash",
      "hooks": [
        {
          "type": "prompt",
          "prompt": "Command: $TOOL_INPUT.command. Analyze for: 1) Destructive operations (rm -rf, dd, mkfs, etc) 2) Privilege escalation (sudo) 3) Network operations without user consent. Return 'approve' or 'deny' with explanation.",
          "timeout": 15
        }
      ]
    }
  ]
}
```

It is registered on the `PreToolUse` event with the matcher `"Bash"` and a timeout of 15. The prompt inserts the command through `$TOOL_INPUT.command` and names three things to look for: destructive operations, privilege escalation with sudo, and network operations without user consent. The LLM is asked to return 'approve' or 'deny' along with an explanation.